"What's the request latency for my checkout service?" is the sample question that Anthropic's guide "Building effective AI agents" gives for conversational exploration of observability data. In response, Claude automatically locates the metrics that matter and builds suitable queries in PromQL and LogQL, two query languages. Because the input is natural language, people from junior engineers up to CTOs can use it. The product in this example is Grafana's intelligent assistant, which Claude powers.